**What's the command to subscribe to another Claude Code session finishing?**

You ask in ordinary words. Describe to Claude what you are waiting for, for example:

```text
Tell me when the migration session finishes what it's working on
```

Claude then sets up the subscription through the `notify_when_idle` input of its `SendMessage` tool, which you never call yourself. It can attach the request to a message it was already going to send, or make the request alone. The result is one notice when the other session next goes idle (finishes a turn with nothing queued) or exits. This works for your sessions on the same machine, with Claude Code v2.1.236 or later in both.